**I graduate soon and I'm more stressed about job hunting than exams. I assumed the Claude Academy student course was only about coursework. Does it help with careers at all?**

It covers careers as well as academic work. AI Fluency for students teaches you to use AI for three job-related tasks: career exploration, improving your CV or resume, and interview practice. The course attaches a condition to all three, which is that you maintain your authentic voice while using AI. Career planning is part of the course's second section, "AI Fluency Framework applications for students", which applies the 4D Framework (Delegation, Description, Discernment, and Diligence) to learning and career planning.